**Q: Uptime matters most for our chatbot, and we don't care which region answers. Surely the most available option for Claude on Bedrock is also the priciest?**

It works the other way around. Claude in Amazon Bedrock (`bedrock-mantle`) offers a global endpoint that routes requests dynamically across all available regions for maximum availability, and it has no pricing premium. The 10 percent premium applies to regional endpoints, which stay in one region.

Check that your model is served globally. The global endpoint covers Claude Fable 5.1, Claude Fable 5, Claude Opus 5.5, Claude Opus 5, Claude Opus 4.8, Claude Opus 4.7, Claude Sonnet 5.5, Claude Sonnet 5, Claude Haiku 5.5, and Claude Haiku 4.5.